Claude may see your password if a website displays it on the page, even though Anthropic hides password fields from Claude. Once signed in, Claude can also view and use the site's content. The stored password itself goes to the sign-in page of the exact site it was saved for and stays out of the chat. This is how saved logins handle credentials. The feature, which lets Claude sign in through its browser, is a beta gradually reaching US users on Pro, Max, and Ultra plans.